**Handover memo: the desktop agent you are inheriting**

You're taking over our agent, which runs `claude-opus-5-6` through the computer toolset in Anthropic's Python SDK. The toolset is in beta, and TypeScript has it too. Our driver is the class that moves the mouse, presses keys, and takes screenshots.

Please don't assume a person is watching. The SDK never asks anyone on its own. It executes whatever our `confirm` callable approves, and a driver built with no `confirm` would have every call executed, each click included. Any approval prompt you see comes from our code.

That callable is also the SDK's whole part in the five recommended safety steps. It applies the step that gates actions with real effects. The remaining four are ours: isolating the desktop, keeping terminals and launchers off it, refusing input it shouldn't honor, and distrusting the screen. The security considerations for the computer use tool apply on top of these.

On isolation, keep the current layout. Every session gets its own minimal-privilege container or VM. It holds no credentials, mounts nothing from the host, and has only the applications the task needs installed. The process that calls the Claude API runs outside it. This setup is for anything other than a throwaway machine, which describes all of our deployments.

On the screen, remember that what is displayed steers the model's next action. A web page or a pop-up notification can try to make it type into the wrong window or trigger something with real effects. If you add code that reads window titles or clipboard text, treat those strings as untrusted like everything else on the screen. Don't run them, and don't forward them without a check.